**`cost-optimize` and where it placed cache breakpoints**

`cost-optimize` is a command in the Claude API skill. In an earlier run, it produced the prompt caching setup that Anthropic then measured on the tau2-bench retail harness on September 8, 2026. The setup consists of two cache breakpoints, the first on the system prompt and the second on the latest message. Compared with the harness as shipped, which caches nothing, it lowered cost per task by 72% for Claude Sonnet 5 at default effort.